Debugging a freight-quote agent from scattered `puts` output is wearing down a developer at a shipping broker, who wants to click through to any given run. The team has also just moved its API key out of the Default workspace into one of its own.

Every Claude Managed Agents session has a trace that can be viewed at a URL built from the session ID. In Ruby, after `client.beta.sessions.create` returns `session`, the link can be printed directly:

```ruby
puts "Trace: https://platform.claude.com/workspaces/default/agents/sessions/#{session.id}"
```

The `default` segment is correct only for API keys in the Default workspace. Since the broker's key now lives elsewhere, that workspace's ID has to replace it, here held in the app's own `workspace_id` variable:

```ruby
puts "Trace: https://platform.claude.com/workspaces/#{workspace_id}/agents/sessions/#{session.id}"
```